# Review notes: a local MCP server over Streamable HTTP

A developer submitted a Model Context Protocol (MCP) server that runs on a laptop and uses the Streamable HTTP transport, revision 2026-07-28. The reviewer recorded its behavior as follows:

```text
bind address:                 0.0.0.0
endpoint:                     POST /mcp
invalid Origin header:        request is processed normally
authentication:               none
accepted notification POST:   success status with a JSON body
```

**Endpoint: approved.** The server is an independent process that can serve several clients, and it offers one path that supports POST. The transport requires exactly this single path, known as the MCP endpoint.

**Origin handling: must fix.** Validating the `Origin` header on all incoming connections is mandatory, because it prevents DNS rebinding attacks. When the header is present and invalid, the required answer is HTTP 403 Forbidden. The body may hold a JSON-RPC error response that has no `id`.

**Bind address: should fix.** `0.0.0.0` listens on all network interfaces. A server running locally should bind only to localhost, `127.0.0.1`.

**Authentication: should fix.** Servers should implement proper authentication for all connections. Without `Origin` validation, localhost binding and authentication, an attacker could use DNS rebinding to interact with a local MCP server from a remote website.

**Notification replies: must fix.** An accepted JSON-RPC notification must get `202 Accepted` and no body. If the server cannot accept the notification, it must return an HTTP error status such as `400 Bad Request`, optionally with a JSON-RPC error response that has no `id`.